**Running the Connect storage command exactly as shown**

The **Connect storage** dialog in the Claude Console gives a command for Amazon S3 customer-owned storage under Enterprise Frontier Safeguards (EFS, in beta). Run it exactly as shown so that the external ID and role names are right. Otherwise, **Test setup** can report "Anthropic could not assume the verify role". If you changed the organization ID, run the dialog's command again, unless your CloudFormation stack's name differs from the one in the command. If Terraform then stops because the organization ID changed, its message says what to add to the command.